Every client config at a tutoring-center chain holds the text `<pick-a-strong-server-api-key>`, and it works as the password. That is the sample server API key of self-hosted Claude Managed Agents. It is publicly known, and when you upgrade from 0.17.0 or earlier, the new release doesn't start with it.

Replace it on the running release while no session is running:

1. Stop your clients and any workers of your own, then wait for sandboxes to save their memory store files.
2. Generate a key with `openssl rand -hex 32`.
3. Set it as `CMA_SERVER__API_KEY`.
4. Save the logs, because the restart erases them and you need them to check for misuse.
5. Restart the server.
6. Give the key to your clients, then start them and your workers again.

After the restart, a client that still sends the sample key gets a `401` error.